Claude Code Analytics API data typically becomes available within 1 hour after a user's activity completes. Responses also apply a cutoff: they contain only data that is older than 1 hour. The cutoff exists to keep pagination consistent while a client follows `next_page` cursors through a result set. A request for the current UTC day therefore omits the most recent hour of Claude Code activity.